**Q: Am I right that a minor release of the `anthropic` crate can change retry behavior or raise the Rust version I need?**

Yes. According to the CLAUDE.md of anthropics/anthropic-sdk-rust, the `anthropic` crate, Anthropic's Rust client library for the Claude API, follows SemVer as Cargo defines it. Four things may change in a minor release: beta items, defaults, retry rules and the minimum Rust version. When they do, the changelog says so.

Additions are also allowed without a breaking release, since new fields, variants and methods are not counted as breaking.